`client.messages.batches.results_streaming(batch.id)` gives a Ruby program access to the output of a Claude API Message Batch, which is a group of message requests submitted together. The call takes the batch ID, and its return value is iterated with `.each`. Every entry carries a `custom_id` and a `result`.

```ruby
client.messages.batches.results_streaming(batch.id).each do |entry|
  puts "#{entry.custom_id} -> #{entry.result.type}"
end
```

The `_streaming` suffix is part of the name. The Claude Ruby SDK has no `batches.results` method, so a call written with that shorter name won't work.